A contractor named Yusuf joins a client whose GitHub organization makes members log in through the company's identity system. When he runs `/autofix-pr` in Claude Code to start a cloud session, he gets:

```text
Your GitHub organization requires single sign-on. Disconnect and reconnect GitHub on the Connectors page in Claude on the web, click Authorize next to your organization when GitHub asks, then try again.
```

Order matters here, because one step comes before those in the message:

1. Sign in to the organization with single sign-on on GitHub.
2. Open claude.ai/customize/connectors, then disconnect and reconnect GitHub.
3. When GitHub asks, click **Authorize** next to the organization.
4. Run the Claude Code command again.

Claude Code stopped during its check of Claude's access to the repository, so no cloud session was created on the first attempt.